**Code review: mixing a heredoc with flags in `ant`**

A pull request creates a beta Managed Agents agent with Anthropic's `ant` CLI:

```sh
ant beta:agents create \
  --model '{id: claude-sonnet-5-6}' \
  --tool '{type: custom, name: search_docs, description: Search the docs, input_schema: {type: object, properties: {query: {type: string}}}}' <<YAML
name: Research Agent
model: {id: claude-opus-5-6}
system: |
  Prices look like $PRICE.
tools:
  - type: agent_toolset_20260401
YAML
```

**Comment 1: the toolset is lost.** `ant` merges the stdin body with flags, and for a top-level scalar or array field the flag wins. Repeating `--tool` does append elements, one per use, but the array built from flags displaces the `tools` list from stdin entirely. This agent would get `search_docs` alone. List both tools in the YAML, or pass two `--tool` flags.

**Comment 2: the model is set twice.** `model` is an object field on `beta:agents create`. Which side prevails for an object can vary with the `ant` version, so this script could select either `claude-sonnet-5-6` or `claude-opus-5-6`. Keep it in exactly one place.

**Comment 3: the delimiter is unquoted.** With `<<YAML`, the shell expands `$PRICE` before `ant` sees the prompt. Write `<<'YAML'` to turn expansion off.

A smaller point: overriding a scalar is predictable. Adding `--name "Other Agent"` would beat the `name:` line in the body.